**Reading the `organization_media_urls_disabled` error code**

`organization_media_urls_disabled` tells a Messages API caller two things: the request carried an image or PDF with a `url` source, and the organization has **Allow images and PDFs by URL** turned off in the Claude Console. Sources given as base64 or as a Files API `file_id` are unaffected. This Python SDK request embeds the image as base64 and so avoids the error:

```python
import anthropic

image_data = "iVBORw0KGgoAAAANSUhEUgAAAAEAAAABCAIAAACQd1PeAAAADElEQVR4nGP4z8AAAAMBAQDJ/pLvAAAAAElFTkSuQmCC"

client = anthropic.Anthropic()
message = client.messages.create(
    model="claude-opus-5-6",
    max_tokens=1024,
    messages=[
        {
            "role": "user",
            "content": [
                {
                    "type": "image",
                    "source": {
                        "type": "base64",
                        "media_type": "image/png",
                        "data": image_data,
                    },
                },
                {"type": "text", "text": "What does this image show?"},
            ],
        }
    ],
)
print(message)
```